**We resell Claude inside our product and we'll run the EFS bucket deploy ourselves for one client. Since we're the ones deploying, the user profile bit doesn't apply, right?**

It applies no matter who runs the deploy. An Enterprise Frontier Safeguards (EFS) bucket for one customer of a company that offers Claude to its own customers must not be deployed without `UserProfileId`, the customer's `uprof_` ID, which your company has. Append it to the CloudFormation command:

```
UserProfileId=<that customer's user profile ID>
```

With the value set, the roles accept only the calls Anthropic makes for that customer. Left empty, they accept Anthropic's calls for the whole organization named by `OrganizationId`, which can include your other customers. If your copy of the file already has a `UserProfileId` written in, pass that same value.